**The `output_config` body field**

`output_config` is the request body field in which Claude Code carries three kinds of settings: effort, the structured-output format, and task budget. Each of the three is paired with its own beta header, so an LLM gateway should forward the field and its headers together. When the pairing is broken, Amazon Bedrock and Google Cloud's Agent Platform (formerly Vertex AI) upstreams answer with a `400` naming `output_config`, often worded `Extra inputs are not permitted`.